Charges appear on the Claude API bill during a cost-reduction project even before any saving is realized. They come from measurement: establishing what the workload costs today requires calling the model, and confirming the effect of each change requires calling it again. These calls spend real money, which is why they need approval in advance. The runs responsible are the baseline run and the validation pass made for every lever.